# Walkthrough: adding computer use to a Claude Haiku 4.5 agent with the January beta version

An agent on Claude Haiku 4.5 already has the bash and text editor tools. Its owner now adds computer use, the tool that lets Claude take screenshots and drive a mouse and keyboard, through one of the tool's two earlier versions.

**Step 1: match the version to the model.** The earlier version for Haiku 4.5 is `computer_20250124`. Four other models share it: Claude Sonnet 4.5, Claude Opus 4.1, Claude Sonnet 4, and Claude Opus 4. Those four are retired on Anthropic-operated platforms, while partner-operated platforms decide their own retirement schedules.

**Step 2: opt in to the beta on each call.** This version is in beta, and every request needs its header:

```
anthropic-beta: computer-use-2025-01-24
```

The other earlier version, `computer_20251124`, is also a beta and pairs with `computer-use-2025-11-24`. SDK users call the beta namespace and pass the value through `betas`. C# and Go spell it `Betas`, Java uses `.addBeta()`, and Rust uses `.add_beta()`.

**Step 3: leave the other tools alone.** The header is there for computer use only. Bash and the text editor need no such header, even when all three tools travel in one request.

**Step 4: look up the fields.** Parameters for both earlier versions are documented in the beta Messages API reference.

**Step 5: allow for the overhead.** Either earlier version adds 466–499 tokens to the system prompt and about 735 input tokens for each tool definition, a figure measured with `computer_20250124`. One computer use definition therefore comes to roughly 1,200 to 1,235 tokens. The newer `computer_toolset_20260801` has a different figure: about 4,500 input tokens with its default members, covering the member definitions and the tool use system prompt.